**Q: My Zoom cloud recording downloads sometimes fail halfway and I lose the file. Does the Zoom plugin for Claude show a way to try again automatically?**

Yes. The Recording Download Pipeline guide in the partner-built Zoom plugin, part of the anthropics/knowledge-work-plugins repository, handles failed downloads with the Node.js package `async-retry`. The guide has a function called `uploadToS3` that streams a recording file from Zoom into an S3 bucket. It wraps that call in a second function, `downloadWithRetry`, so a thrown error leads to another attempt. In outline:

```javascript
const retry = require('async-retry');

async function downloadWithRetry(file, meetingUuid) {
  return await retry(
    async (bail, attemptNumber) => {
      console.log(`Attempt ${attemptNumber} for ${file.file_type}`);
      return await uploadToS3(file, meetingUuid);
    },
    { retries: 3 }
  );
}
```

The full version also catches errors to treat 404 and 401 responses differently, and it sets timing options.